**A temporary change of base URL in a running Java application**

One code path has to send its Claude API requests to `https://example.com` and retry up to 42 times, while everything else continues as before. Building another client for this would add a second set of connection and thread pools. The Anthropic Java SDK avoids that cost with a call that derives adjusted settings from an existing client or service, reuses its pools and modifies nothing on the original. The call is `withOptions()`:

```java
AnthropicClient clientWithOptions = client.withOptions(optionsBuilder -> {
    optionsBuilder.baseUrl("https://example.com");
    optionsBuilder.maxRetries(42);
});
```

Here `client` is an existing `AnthropicClient`, and requests made through it still use its original configuration.